The dashboard of Anthropic's Ship Your First Managed Agent workshop marks the agent's tool calls as either `sandbox` or `local`. A `sandbox` call runs in the agent's cloud container on Claude Managed Agents. A `local` call runs on the participant's laptop, inside the `handle_tool()` function. Participants are told to watch these calls in Part 1, when they first question the agent.